**Preparing an A4 scan for a standard-tier Claude model**

An A4 page scanned at 130 DPI measures 1075×1520 pixels. Both sides are below 1,568 px, yet the page costs 39 × 55 = 2145 visual tokens, more than the 1,568 that a standard-resolution-tier Claude model allows. The target size is 924×1307. In Python you obtain that pair from Anthropic's reference helper `resized_size` with its default limits, and one Pillow line unpacks the image's current size into the helper and applies the result.

```python
# image is a Pillow image of the 1075x1520 scan
resized = image.resize(resized_size(*image.size))  # 924x1307
```